Artifacts can outlast the Cowork chats and tasks that Claude Desktop deletes under a retention period, which organizations using their own model provider can set. An artifact Claude made in a task stays. A chat's artifact stays if you used it within the period. Chat artifacts remain up to 30 days longer while a scheduled task's run is overdue or still going, or after the last run of a scheduled task that is on failed or started without one of its folders. A task in a paused project gives no such extension.